Yuki is writing the configuration file for a language-tutoring service. She knows the Claude tiers by their everyday names but needs the exact strings that her code must send.

On the Claude API, the `model` parameter takes a model ID. The current models and their IDs are:

| Tier | Current model | Model ID |
|---|---|---|
| Claude Fable | Claude Fable 5.1 | `claude-fable-5-1` |
| Claude Opus | Claude Opus 5 | `claude-opus-5` |
| Claude Sonnet | Claude Sonnet 5 | `claude-sonnet-5` |
| Claude Haiku | Claude Haiku 4.5 | `claude-haiku-4-5` |

In these IDs, the dot in a version number is written as a hyphen, so 4.5 appears as `4-5` and 5.1 as `5-1`. For quick, high-volume vocabulary tagging, Yuki would pass `model="claude-haiku-4-5"` to `client.messages.create` in Python. For most of her production work she would pass `model="claude-sonnet-5"`.